The notify-templates skill of the StockPilot inventory-agent workshop attaches one requirement to its routing table: "When you escalate beyond the default channel, add one line saying which threshold was crossed." The default is the `ops` channel. A message that Claude sends to the purchasing lead about a large order, for instance, would include a line stating that a single purchase order exceeded $25k.